Whether MCP servers can deliver skills right away comes down to the Claude plan in use. Pro, Max, and Ultra plans have the capability enabled by default. Team and Enterprise members who sign in with /login find it off, and it stays that way until an admin (an Owner) enables it. Anthropic set out these defaults on November 24, 2026 for the beta called Skills over MCP.